Forward slashes are mandatory for the paths inside a plugin zip uploaded to Claude for Government. A single enclosing top folder is acceptable as long as the plugin contains no other dot-prefixed files than those allowed, such as `.claude-plugin/` and a root `.mcp.json`. On Windows, the zipping tool matters: Windows PowerShell 5.1's `Compress-Archive` may emit backslashes that get the file refused, whereas the File Explorer command that writes the correct separator is **Compress to ZIP file**.